**Letting the agent use a second disk**

Sensor exports for a greenhouse operator sit in `/data/sensors`, while the worker's working directory is `/workspace`. Before each session, the developer copies the files across so that the crop-analysis agent can search them. The agent runs on Claude Managed Agents (beta, header `managed-agents-2026-04-01`) with a self-hosted Python SDK worker.

The copying can go. `AgentToolContext`, the object that defines the working directory and path policy for tool calls, has an `allowed_roots` option (TypeScript: `allowedRoots`; Go: `AllowedRoots`). It lists directories that the file tools can reach in addition to the working directory. Adding `/data/sensors` opens that folder to `read`, `write`, `edit`, `glob` and `grep`, so the agent can change files there as well as search them.

Leaving a folder off the list does not seal it. This confinement is a guardrail for the file tools, not a sandbox, and `bash` is not constrained by it.